# When a score change counts as evidence

A number that moves after a code or prompt change invites a causal story. Eval hill-climbing, in which a Claude-powered app is revised and rescored against a fixed eval each round, applies three tests before accepting that story.

**Did the mechanism run?** Suppose a round is meant to make an agent produce a chart file. A wiring probe before the loop showed that chart production is possible, but possibility is all it showed. Whether charts were produced in this round is answered by an engagement rate, tracked in its own column beside the score. Memory writes and tool calls are measured the same way. A score that changed while this rate held steady most likely reflects noise or a harness artifact, and the cause should be identified before any further change is layered on.

**Do the splits agree?** The train split holds the cases that the analyzer reads, and the test split shows whether a gain carries beyond them. A rise on train alone signals overfitting to those cases, so the change is reverted and the next round takes a different approach. A round that also regresses on train is reverted too, ahead of the following round, so that later edits don't rest on it. The reverse split, train lower and test higher, is regarded as noise when reps are few, and it earns a place only by recurring in a second run.

**Is the size believable?** With a model-as-judge grader, an outsized jump deserves doubt before celebration. A judge that is being gamed cannot be told apart from a breakthrough until someone looks at the outputs.